By default, Claude Code looks for a plugin's output styles in `output-styles/` and its workflows in `workflows/`. To keep them elsewhere, name the files or directories in the manifest, `plugin.json`: style locations go in `outputStyles`, and workflow `.js` files or their directories go in `workflows`. Either key accepts one path or several in an array. Setting a key substitutes for the matching default scan instead of adding to it.